A build engineer on Linux tries to lock the whole disk against changes and then reopen a single working folder, the way he would for reading. His job still cannot save anything in that folder. His settings say:

```json
"allowWrite": ["/", "/work"],
"denyWrite": ["/"]
```

With Anthropic Sandbox Runtime (srt), `denyWrite` overrides `allowWrite`, and on Linux and Windows that holds even when the `denyWrite` entry is at or above the `allowWrite` one. The deny on `/` therefore leaves `/work` read-only rather than writable, however specific the allow looks. Turning on debug logging with `SRT_DEBUG` would have shown him a warning that names both paths. Since srt denies writes everywhere by default, the deny on `/` is not needed for his goal: listing `/work` alone in `allowWrite` is the explicit allow.